`claude plugin disable <plugin>@claude-community` is the shell command that turns off a plugin's copy from Claude Code's deprecated `claude-community` marketplace. Run it once a replacement is in place, such as the claude.ai copy, so that the next session loads the replacement:

```bash
claude plugin disable <plugin>@claude-community
```

When the plugin was installed at project scope, run the command in the project and add `--scope local`, which disables the plugin for you alone.